"Request more usage" is the option that Claude Enterprise users can click once they have hit their spend limit. It sends an increase request to admins without the user having to leave Claude. Before that point, users get an in-product notification as they approach the limit. Members of a group with a pooled budget face one more condition: usage can pause when the shared pool runs out, even for someone who hasn't reached their own limit.